**We're still on Sonnet 4.6 and Opus 4.6 in Microsoft Foundry. Any way to get the million-token context in Claude Code without upgrading models?**

Yes, both can reach the 1M token context window, but you have to opt in. Append the `[1m]` suffix to the deployment name in `ANTHROPIC_DEFAULT_OPUS_MODEL` for Opus 4.6, or in `ANTHROPIC_DEFAULT_SONNET_MODEL` for Sonnet 4.6. With placeholder names standing in for your own deployments:

```bash
export ANTHROPIC_DEFAULT_OPUS_MODEL='your-opus-deployment[1m]'
export ANTHROPIC_DEFAULT_SONNET_MODEL='your-sonnet-deployment[1m]'
```

These two models differ from the group that gets 1M by default on Microsoft Foundry: the Fable models, Sonnet 5 and later, Haiku 5.5, and Opus 4.7 and later. For that group, the suffix can be left off a deployment name that Claude Code can match to its model.